**The `--cli` flag of the MCP Inspector**

The `--cli` flag runs the MCP Inspector, a testing tool for MCP servers, on the command line. Without it, the Inspector opens in a web browser, where the Tools tab shows the server's list of tools and the result of each call. Place the flag directly after `inspector`. The abilities stay the same, requests go one at a time, and the Inspector prints the tool list and results. A call to a Python server looks like this:

```bash
npx @modelcontextprotocol/inspector --cli python path/to/server.py \
  --method tools/call --tool-name find_available_rooms \
  --tool-arg day=2027-03-02 --tool-arg hour=10 --tool-arg people=6
```